**Q: I added a plugin in Claude Desktop this morning. I assumed it lives only in that app, so do I have to set it up again for Claude Code?**

No. A plugin, which is a group of files that teaches Claude a specific job, is saved to your account when you add it in Claude Desktop or in Claude on the web. Because it's tied to your account, it follows you to Claude Code as well.

The exception is a plugin that your organization distributes. Those work differently: they usually come from a private marketplace that your admin manages, and the admin can either offer a plugin for people to install or have it installed by default.